**Zoom Video SDK, React Native: smallest join call?**

The Zoom plugin in the anthropics/knowledge-work-plugins repository, a partner-built Claude plugin for Zoom integrations, gives this as the minimal shape:

```ts
await zoom.joinSession({
  sessionName: 'my-session',
  token: '<VIDEO_SDK_JWT>',
  userName: 'Mobile User',
  audioOptions: { connect: true, mute: false },
  videoOptions: { localVideoOn: true },
  sessionIdleTimeoutMins: 40,
});
```

It is a single awaited call to `zoom.joinSession` that takes one config object with six fields. Three hold strings: `sessionName`, `token` and `userName`, where `token` carries the Video SDK JWT (JSON Web Token) signed by the backend. Two are nested objects, `audioOptions` and `videoOptions`. The last, `sessionIdleTimeoutMins`, is a number.